**Our shopping assistant uses Claude's browser use tool. We ask the user for approval once per Claude response. Is that the right place for the check?**

Move it down a level. With the `browser_toolset_20260801` toolset, a single turn can carry several tool calls, so make the confirmation check in your executor, the code that runs those calls, before each call. One turn might click a field, type text, and press Enter, and any call in such a batch could be the one that matters.

A human should confirm consequential actions and anything that requires affirmative consent. That covers purchasing, modifying accounts, messaging, and accepting terms. For a shopping assistant, the call that places an order should wait until a person approves it.